**`provider "anthropic"`: the required ID and the optional ID**

`provider "anthropic"` is the block that configures the Anthropic Terraform provider. On the Claude API it takes a mandatory `organization_id` and an optional `workspace_id`, whose value has the form `wrkspc_...`.

```hcl
provider "anthropic" {
  organization_id = "00000000-0000-0000-0000-000000000000"
  workspace_id    = "wrkspc_00000000000000000000000"
}
```

The organization ID appears on the Claude Console's Organization settings page and in the output of `ant auth status`. The workspace ID is under Workspaces in the Claude Console. These arguments apply to the Claude API; the cloud platforms are configured with different ones.